# Planning memo: which of our four services adopt Claude API version 2026-10-21

All four services below run on Claude API version `2023-06-01` through Anthropic SDKs. Three upgrade now and one waits.

| Service | SDK | Plan |
|---|---|---|
| Ticket summarizer | Python, `anthropic` package | Upgrade to 2.0.0 |
| Storefront chat | Ruby, `anthropic` gem | Upgrade to 2.0.0 |
| Catalog agent | Java, `com.anthropic:anthropic-java` with `anthropic-java-mcp` | Upgrade both to 3.0.0 |
| Report writer | Python, calling a Claude model numbered 4.6 on Amazon Bedrock | Hold |

**Targets.** Each version in the table is the first in its language to use `2026-10-21`. Python and Ruby share the number 2.0.0, and Java's is 3.0.0. The catalog agent's `anthropic-java-mcp` dependency changes in the same upgrade, because its 3.0.0 release goes with `anthropic-java` 3.0.0. The same would hold for `anthropic-java-bedrock`, `anthropic-java-vertex`, `anthropic-java-aws`, `anthropic-java-foundry` or `anthropic-java-google-cloud`.

**The hold.** On Amazon Bedrock, only Claude 4.7 and later models can use `2026-10-21`. Calls there to anything numbered 4.6 or lower keep the API version they use today, so the report writer stays on its installed SDK version. Had it set the API version directly, it would keep sending the current one. Its route forward is to change to a Claude 4.7 or later model first and upgrade afterwards.

**Order of work for each upgrading service.**

1. Switch to `2026-10-21` by upgrading the SDK.
2. Fix each breaking change that touches the service, and make the code changes the new SDK version needs.
3. Test against `2026-10-21` before release.

Steps 1 and 2 ship in one release, so no service deploys the new version ahead of its fixes.